API key authentication on Claude Platform on AWS carries the same IAM requirements as SigV4 request signing, plus one more. A principal that uses a key needs every permission that a SigV4-signing principal needs, including the STS actions `sts:GetWebIdentityToken` and `sts:TagGetWebIdentityToken`. It must also be granted `aws-external-anthropic:CallWithBearerToken`. Give that action to the principals that should be allowed to authenticate with a key.